**Does Anthropic check that what I charge a customer was really their usage?**

*For instance, a bug tags customer B's job with customer A's user profile.*

The Claude API can't check this for you, so getting it right is your responsibility. Linked billing, a beta feature of Claude Platform OAuth, is meant only for usage that the customer directs you to make: the Claude usage that the customer and their users cause in your product.

Work for other customers falls outside that, as do your own testing and evaluations. In your example, B's job must not be billed to A, so make sure that the `anthropic-user-profile-id` header, which names the customer's user profile, matches the customer who caused the request.